The volunteer who maintains a community radio station's playlist-logging agents has loaded a backup into a second database and started typing database names by hand to switch it in. The station runs self-hosted Claude Managed Agents on Docker Compose, where the `postgres` container already sets `$POSTGRES_USER` and `$POSTGRES_DB`, so both should be left as written.

Two commands, run from the old release's Compose directory, complete the swap. The first keeps the current database on disk with `_upgraded` appended and gives the restored one the original name, so connection settings keep working:

```bash
docker compose exec -T postgres sh -c 'psql -U "$POSTGRES_USER" -d postgres \
    -c "ALTER DATABASE $POSTGRES_DB RENAME TO ${POSTGRES_DB}_upgraded" \
    -c "ALTER DATABASE ${POSTGRES_DB}_restored RENAME TO $POSTGRES_DB"'
```

The second rebuilds the statistics that PostgreSQL plans queries with:

```bash
docker compose exec -T postgres sh -c 'psql -U "$POSTGRES_USER" -d "$POSTGRES_DB" -c ANALYZE'
```